**Q: I got Claude Code to publish an artifact listing my open issues. If I rearrange them on the page, how does Claude find out what I decided?**

Ask Claude to add an export control that produces text you can paste into the terminal. An artifact, the live web page that Claude Code publishes to claude.ai, then works as a lightweight editor: you make the decision on the page, copy the result, and paste it into the session, so the outcome doesn't stay stranded on the page. A triage board shows the pattern:

```text
Make a triage board artifact with each open issue as a draggable card across Now, Next, Later, and Cut columns. Add a "Copy as prompt" button that gives me the final ordering to paste back here.
```